**Q: I just pressed Enter and kept the default when Claude asked about study design for the sample size. I assume that doesn't count as a real choice, so there's no conflict with my protocol saying non-inferiority?**

That assumption is mistaken. In Anthropic's clinical-trial-protocol skill (life-sciences repository), keeping the superiority default counts as an answer. If Section 4 (Study Design) of the protocol names one design and your answer during the sample size questions names another, the skill instructs Claude to tell you that the two differ, so you can correct whichever one is wrong. In your case Section 4 says non-inferiority and your answer is superiority, which is exactly such a mismatch, and the calculator is not run because non-inferiority appears in Section 4.